Two GitHub App installations can share one numeric installation ID when they live on different hosts, such as github.com and a GitHub Enterprise Server host. In the Compliance API's `ccr_agent_proxy_profile_created` activity for a Claude Code agent proxy profile, `github_installation_id` alone therefore may not tell two `github_access` entries apart. A second value, naming the installation's GitHub host configuration, separates them. Entries for github.com installations do not carry it. That value is `ghe_configuration_id`.